A nonprofit's program director wants a full-year picture of how one grant writer has used Claude. In the Team plan reports, the writer's activity on the newest line covers only the recent stretch, and the director wonders where the earlier months went.

Those months remain under their original labels. Chat and Cowork unified is the reporting line for the new unified Claude experience, which combines chat and Cowork in one conversation. Data on that line starts the day a member first gets access to the experience. Whatever the grant writer did before that day stays under Chat or Cowork and isn't moved over. For the whole year, the director reads Chat and Cowork for the period before the writer's access began, and Chat and Cowork unified for the time the writer has had access.